Words such as "personalized", "suggested", "generated", "automated" and "intelligent" in a product requirements document can signal AI even where the document avoids that term. The thing behind them may be an outside or in-house model, a vendor feature powered by AI, automated scoring or classification, generative content, recommendations or predictions. Spotting these is the job of the AI detection check, which the launch-review skill in Anthropic's claude-for-legal product-legal plugin places before its walk through the review framework.